**Q: What order of edit sizes does /vendor-ai-review follow when redlining?**

In Anthropic's ai-governance-legal plugin (claude-for-legal repository), the `/vendor-ai-review` skill defaults to the smallest edit that achieves the playbook position, meaning the team's configured stance on that contract term. It climbs a ladder one rung at a time:

- Replace a word before a phrase, as in "twelve (12)" → "twenty-four (24)".
- Replace a phrase before a sentence, as in "paid by the Buyer" → "paid and payable by the Buyer".
- Restructure a subclause before replacing the sentence, for example by adding "(a)" and "(b)" to split a compound condition.
- Replace a sentence before replacing the clause.

Whole-clause replacement comes last and only under a narrow condition.